**Reading an HTTP 400 from a batch deletion**

If a Claude API request to delete a Message Batch fails with HTTP status 400, the status alone doesn't separate the endpoint's listed errors, because both of them use it. Look in the response body at `error.details.error_code`. Apart from the general HTTP errors that every method may produce, the Delete a Message Batch endpoint in the beta API reference has two codes for that field: `organization_on_hold` and `claude_code_key_creator_not_member`.